**Moving a Claude integration to Microsoft Foundry: a 400 to expect**

Code that works against the Claude API can start failing after it's pointed at Microsoft Foundry. If the failure is a 400 `invalid_request_error` saying that a parameter "is not supported for Azure AI Foundry requests," the naming difference isn't a sign of misrouting. Azure AI Foundry is what this message calls Microsoft Foundry. The real cause is a feature that the platform lacks: server-side fallback, the beta in which the API retries a refusal on a second model. Its `fallbacks` parameter is the one that the message names.